A summed total says how many tokens Claude Code has used, but not how fast it is using them. The pace of token consumption over time calls for a rate query in Prometheus, and such a query works only when multiple data points exist. For this purpose, the Claude Code ROI guide in the anthropics/claude-code-monitoring-guide repository gives the following PromQL:

```promql
rate(claude_code_token_usage_tokens_total[5m])
```